**Does a call carried past a compaction summary still count?**

It does. When a conversation with async tools has been summarized by compaction and Claude still receives a call after the summary, that call contributes to the measured size of the request. So do the wait tool and whatever text the API adds to results. All of these are included by token counting on the Claude API, which treats an async tools request by the rules of a Messages request.